`on-work.sh` in Anthropic's openshell-policy quickstart stops the sandbox when the dispatcher is stopped mid-turn. That kills the worker without its own shutdown, so the Claude Managed Agents session can stay parked on its tool call until this command is run for it:

```
agentpolicy resume --session
```

The architecture document notes that signalling `ant` inside the sandbox first would let it hand the work item back.